When a commerce-agents shopping or merchant agent runs on a model before 5.5, its conversation stays a cache read only for as long as the per-request context text is unchanged. The cause is placement: for those models, the reference agents send the context as a second system block that follows the static block's cache breakpoint. Other differences for these models are listed in the anthropics/commerce-agents repository under "Earlier models" in `docs/deployment.md`.